Before her clinic's quarterly review, office administrator Hana plans to ask the Claude app for an Excel workbook built from her patient-education numbers. She needs a real file whose totals calculate and whose weak results stand out in color, and she wants to know whether anything has to be switched on first.

One setting matters: code execution and file creation must be enabled in Claude's settings. It is essential for creating working Excel dashboards with formulas, charts, conditional formatting (cell styling driven by the values, such as color scales) and interactive elements. Hana should open settings, confirm that code execution and file creation is on, and then upload her XLSX or CSV data and describe the dashboard that she wants. The check belongs before the request, alongside gathering her data files.